**Q: What URL, method, and version headers does pausing an agent take on a self-hosted Claude Managed Agents server?**

Send a `POST` to `/v1/agents/<agent_id>/pause` on your own server, whose address is in `$ANTHROPIC_BASE_URL`. An agent ID looks like `agent_local_011CYm1BLqPXpQRk5khsSXrs`:

```bash
curl "$ANTHROPIC_BASE_URL/v1/agents/agent_local_011CYm1BLqPXpQRk5khsSXrs/pause" \
  -sS \
  --fail-with-body \
  -X POST \
  -H "x-api-key: $ANTHROPIC_API_KEY" \
  -H "anthropic-version: 2026-10-21" \
  -H "anthropic-beta: managed-agents-2026-04-01"
```

The version header is `2026-10-21`, and the beta header is `managed-agents-2026-04-01`. Here `x-api-key` carries the server API key; with a single sign-on token, replace it with `Authorization: Bearer $ANTHROPIC_AUTH_TOKEN`. Before running it, know that a pause ends the sandboxes of the agent's sessions, including idle ones, and that unpausing won't recover their processes, logs, or files outside a `/workspace` volume.